Is there any configuration of Claude Managed Agents (beta) that falls outside its ineligibility for zero data retention (ZDR)? There is exactly one. The general rule is that Managed Agents is not eligible, and its sessions are stateful resources whose transcripts are kept until you delete them yourself. The one case excepted from the rule combines two conditions, self-hosting and Legacy ZDR, and is named self-hosted Managed Agents under Legacy ZDR.